The sales team at an industrial equipment supplier complains that the last campaign delivered hundreds of names and few worth calling. Grace, who leads marketing, needs measures that show quality as well as quantity.

For a lead generation campaign, the `campaign-plan` skill in Anthropic's marketing plugin (anthropics/knowledge-work-plugins) names five success metrics:

- Total leads: the volume of new contacts.
- Marketing qualified leads (MQLs): leads meeting a quality threshold.
- Cost per lead (CPL): the efficiency of spend.
- Lead-to-MQL conversion rate: the quality of the leads generated.
- Pipeline influenced: the revenue opportunity created.

Total leads alone would have made Grace's last campaign look good. The MQL count and the lead-to-MQL conversion rate speak to the sales team's complaint, CPL shows what each contact cost, and pipeline influenced ties the work to potential revenue.